New hires at Wen's game studio keep asking which address to use when they sign in to Claude Code. Wen, the build engineer, wants signing in to lead straight to the studio's own Claude apps gateway, the self-hosted service that handles sign-in and routes inference.

Two login keys in Claude Code's `managed-settings.json` do this. `forceLoginMethod` with the value `"gateway"` selects gateway sign-in, and `forceLoginGatewayUrl` names the gateway. Together they route each developer's `/login` to it:

```json
{
  "forceLoginMethod": "gateway",
  "forceLoginGatewayUrl": "https://claude-gateway.internal.example.com",
  "parentSettingsBehavior": "merge"
}
```

Wen replaces the example URL with the studio's gateway address and deploys the file to each device, typically through an MDM platform. The third key is not a login key: `"parentSettingsBehavior": "merge"` keeps Claude Desktop's delivery of the egress allowlist to its embedded Claude Code sessions working.